**Before a release goes out: has it passed, and where do the values come from?**

Two questions belong in the code that handles Claude's deploy call. Do the application's own records show that the required check passed? If they don't, the call is refused. Do the values that the deploy uses, such as a URL, come from the application's own records? They should. The same pair applies to refunds and payments. These are the safeguards for async tools on the Claude Messages API, where a slow call gets an immediate `status: "running"` result and its outcome is sent later.